Because general, fundamental and tax representations in a purchase agreement typically survive for different lengths of time, the periods are not to be merged or guessed. The instruction to Claude is to take the specific periods from the agreement itself, enter every defined period as its own record, and apply no default. That rule is part of initializing integration-management, the post-closing M&A tracker skill in the corporate-legal plugin of Anthropic's claude-for-legal repository.